**A repository downgraded from write to read-only**

When a Claude Code agent proxy profile, a reusable access-policy bundle, keeps read access to a GitHub repository but loses write access, the repository's ID shows up twice in the update record. It is in `repo_ids_removed` because write access went away, except where the access mode had been "all". It is also in the list of repositories that turned read-only, which holds up to 100 numeric IDs. In the Claude Compliance API feed (`GET /v1/compliance/activities`), that list is `read_only_repo_ids_added`, inside `github_access_changes` on `ccr_agent_proxy_profile_updated`.